**Turning a TypeScript function into something Claude can call**

Claude needs four things before it can run your code: an identifier to call it by, a description for deciding when to call it, a schema of accepted arguments, and a handler that does the work. The Claude Agent SDK for TypeScript collects those four, in that sequence, through the `tool` helper. Import it with `createSdkMcpServer` from `@anthropic-ai/claude-agent-sdk`, and write the schema with `z` from `zod`.

```typescript
import { tool, createSdkMcpServer } from "@anthropic-ai/claude-agent-sdk";
import { z } from "zod";

const convert = tool(
  "convert_units",
  "Convert a value from one unit to another",
  {
    from_unit: z.string(),
    to_unit: z.string(),
    value: z.number()
  },
  async (args) => ({
    content: [{ type: "text", text: `${args.from_unit} to ${args.to_unit}` }]
  })
);
```